A marketing lead at an online store has a script that always produces the same three versions of product copy, whether the item is a garden hose or a pair of headphones. She wants the angles to change with the product.

The Claude Cookbook's orchestrator-workers recipe uses this very job, generating several styles of marketing copy, as its demonstration. One LLM, the orchestrator, analyzes the request and decides at runtime which variations are worth writing. Worker LLMs then write one variation each.

Marketing copy fits the pattern for three reasons. Different products benefit from different angles. The best variations depend on a product's features and target audience. An orchestrator can adapt its strategy to the input where a fixed template cannot. She can start from the recipe's Python class `FlexibleOrchestrator`, which defaults to `claude-sonnet-5-5`. If her variations were predictable and could be defined in advance, simpler parallelization would be the better choice.